A platform engineer supports forty developers who use Claude from the terminal. Their company is leaving Claude Enterprise for its own cloud provider, and she wonders whether the policies she manages centrally today will follow them.

They won't, because Claude Code's server-managed settings don't apply on a cloud provider. Policy for the Claude Code CLI is delivered by file, macOS profile, or Windows registry instead. While setting up the new environment, she deploys Claude Code managed settings that contain:

- The provider variables
- Pinned models
- Model limits
- `allowedProviders`

Developers have a job of their own: pulling down their cloud sessions before the cutoff date. Sending them the developer checklist while preparing users prompts them to do that in time.